Community concerns that need Core Maintainer attention in the Model Context Protocol (MCP) project are carried by the Governance Working Group's Lead to a monthly meeting of Core Maintainers and Working Group and Interest Group leads. Attending it 4 or more times is a six-month success criterion, dated 2027 Q2 on an assumed November 2026 charter approval. A companion criterion asks that each monthly working session held has its notes posted in a live GitHub Discussions category named "Meeting Notes - Governance WG".